A prompt engineer wants to read the instructions that each agent receives before he trusts a multi-agent build, and he needs to know which file governs which role.

In the knowledge-wiki quickstart of anthropics/claude-quickstarts, these are in the `prompts/` folder:

- `analyzer_system.md` and `organizer_system.md` hold the consolidation method, the stage where analyzers check what was filed against the documents and an organizer tidies the whole wiki. Each file ends in an instructions block that the notebook fills when it creates the agents.
- `lead_system.md` is the lead agent's prompt, with the run's standing rules and the report's shape.
- `baseline_system.md` is the baseline analyst's prompt.

The notebook that uses them is `distill_documents_into_knowledge_wiki.ipynb`, which runs on Claude Managed Agents.